**Scheduled task status in Claude Code on the web**

Scheduled task status in Claude Code on the web became more informative in version 2.1.334 (December 1, 2026). The task list could say that a cloud task's last run failed, didn't run or needed input, and History could give the reason a run failed. Most cloud runs linked back to their task. A task's page also labeled any connector that needed connecting or had been removed.